Teams that call Claude through Microsoft Foundry, Claude Platform on AWS, Amazon Bedrock (including bedrock-runtime), Claude Models on Google Cloud in either its Google managed or Anthropic managed form, or the Claude API directly all follow one set of rules for billing declined requests and retries on a second model. Those rules are known as refusals and fallback pricing, and their status is stable on all seven of these platform options.